# Troubleshooting: data still exists after a removal event in the Compliance API

These entries concern the Compliance API activity feed, `GET /v1/compliance/activities`, and cases where an activity looks like a deletion but the data remains.

**The feed shows `org_external_storage_draining`, yet the bucket still holds data.** External Storage is a storage bucket that an organization owns and has registered. Draining starts when a workspace update or archive detaches the storage and leaves no workspace using it. After the detach takes effect, no new data goes to the bucket, but what is already there is kept until it expires. An organization updating its External Storage is a different type, `org_external_storage_updated`.

**A former member's project is still shared.** Check for `org_user_shares_retained`. It records that the member left or was removed while projects, skills, plugins or chats they had shared were still shared, and that the shares were kept. The departure has its own type: `org_user_deleted` when the user was removed from the organization, and `org_user_left` when the user removed themselves.

**A product data deletion was logged, and you want to know what the entry proves.** `org_product_data_deletion_requested` records a request to delete a product's data for all members of the organization. It describes the request being made.

**Synchronized files seem only partly removed.** Two types are involved. `org_sync_deleting_synchronized_files_started` marks the organization starting to delete synchronized files, and `org_sync_synchronized_files_deleted` records that they were deleted. Query both:

```http
GET /v1/compliance/activities?activity_types[]=org_sync_deleting_synchronized_files_started&activity_types[]=org_sync_synchronized_files_deleted
```